A developer building a legacy-code migration agent has written her own polling program for Claude Models on Google Cloud (Anthropic managed). The program is running, yet the connection check reports `workers_polling` as 0.

A missing header can explain this. With self-hosted sandboxes in Claude Managed Agents (beta) on this platform, you write the worker yourself, meaning the process that polls the environment's queue and runs tool calls. The `workers_polling` value in the environment's work stats counts only workers that send the `Anthropic-Worker-ID` header. She should assign her worker an ID that no other worker uses and include that same ID in `Anthropic-Worker-ID` on every poll for work. The ID stays constant from one poll to the next, and a second worker gets a different one. Then she repeats the check and looks for a value of at least 1.